Planning a new Kubernetes deployment, a developer at a knitting-pattern marketplace learns that a predecessor had already set up some link between claude.ai and the pattern server. Nobody remembers which generation of the feature it was.

The tunnel's page in claude.ai answers that. A research preview MCP tunnel can be recognized by any one of these signs:

- The page shows a **Beta** badge.
- The page shows **Beta token**.
- The page has no **Connect tokens** section.

If one sign appears, the developer should read the "Upgrading from research preview" guidance first, before following the Claude Enterprise MCP tunnel setup with Helm, Argo CD, `kubectl apply`, or Kustomize. The third sign also matters in practice, because that setup has an Owner create a connect token under **Connect tokens**.